Eight is the maximum number of repositories you can connect to one Claude Security project, and those repositories may be hosted on GitHub or with other Git providers. Once the project exists and the repositories are connected, Claude does three things: it reads the code, it writes a threat model, and it runs a deep baseline scan for vulnerabilities. This process is named Deep Scan, and it is part of the Claude Security beta on Enterprise plans.